**Q: As an architect, I need dependable Zoom automation underneath and an AI assistant on top. Must I choose between REST and MCP?**

You can use both. For an enterprise AI architecture with a stable core and an adaptive AI layer, the `zoom-general` skill in the partner-built Zoom plugin for Claude (anthropics/knowledge-work-plugins) routes to the hybrid `zoom-rest-api + zoom-mcp`. The skill, which classifies Zoom requests and chains other skills, divides the work this way: the APIs run core system actions, and MCP exposes curated AI tools and context. Hybrid routing is its stated preference whenever a user needs stable automation and AI-driven interactions together.